A chess coaching app has a "how the coach reasoned" panel beside each suggested move. The developer upgraded it from Claude Sonnet 4.6 to Claude Opus 5.6, and the move suggestions kept coming through the Claude API, but the panel went blank.

A default differs on the newer model. Claude 4.7 and later models, including Claude Opus 5.6, return empty thinking text until `display` is set to `"summarized"`. Thinking text is the readable content of the reasoning that Claude does before answering, and it's what the panel renders.

Any application that shows thinking text should set `display` to `"summarized"` when it moves to these models. This is a separate step from switching `thinking.type` to `"adaptive"`, which Claude 4.7 and later models need in place of `"enabled"`. The panel must also cope with replies that contain no thinking, since adaptive thinking happens only when the request calls for it.